**Independent jobs can arrive together in one Claude reply**

When a task breaks into tool calls that don't rely on one another, `claude-opus-5-6` might ask for them all in the same Claude API response. Python code that stops at the first request would leave the rest unexecuted. Handling this case takes three things: go through the reply's complete content list, run each request found there, and return the whole set of results in a single user message. The requests are the `tool_use` blocks, and the pattern is called parallel tool calls.

```python
for block in response.content:
    if block.type == "tool_use":
        print(block.id, block.name, block.input)
```